A Claude Enterprise organization that prefers its own roles can let non-admins run smart reports without using the automatically created **Smart Reports delegates** role. The role supplies only part of what is required, since every individual must also be assigned a scope of groups, departments, or cost centers. To set up the role side, go to **Organization settings > Roles**, look under **Product controls**, and add the permission named **Smart Reports delegated admin**.